**`read_resource` with a personal Microsoft account**

`read_resource` is one of the tools in Claude's Microsoft 365 connector, and personal Microsoft accounts get it with a narrower reach. When the connected account is personal, such as Outlook.com, Hotmail, Live, or MSN, the tool can't read Teams content, SharePoint sites or pages, or meeting transcripts. Personal accounts can be connected on Free, Pro, Max, and Ultra plans, and the option isn't shown on Team and Enterprise plans.